While drawing up a network inventory, Hiro, a site reliability engineer, needs to know whether the Claude apps gateway containers have their own internet-facing addresses and how their outbound calls leave the VPC.

In the gateway's Terraform module for ECS Fargate, located at `examples/gateway/aws/terraform` in anthropics/claude-code, the tasks run in the private subnets and have no public IP. All of their egress goes through the NAT gateway. That covers calls to Bedrock, the identity provider (IdP), Secrets Manager, ECR and CloudWatch Logs.

Hiro should note that the module creates no network of its own. A VPC with two or more private subnets in different availability zones and NAT egress is a prerequisite, and he passes it in through `vpc_id` and `private_subnet_ids` in `terraform.tfvars`.